Someone who opens Claude Code and isn't sure what to ask first, or who wants to try an unfamiliar way of working, can begin from ready-made example prompts organized with task and role tags. Treat each example as a place to begin and adapt it, because it isn't a script. Swap the sample file names, numbers and similar specifics for real ones ahead of sending. This copy-paste collection is called the prompt library.